Amara's test script checks whether the word "correct" appears in Claude's grading reply, and every answer passes, because "incorrect" contains it too. The Claude Cookbook recipe "Building evals" (March 3, 2024) pulls out only the tagged label and ignores the reasoning. Its grader prompt asks Claude to put the verdict in `<correctness>` tags, and this Python function extracts it:

```python
import re

def grade_completion(output, golden_answer):
    messages = build_grader_prompt(output, golden_answer)
    completion = get_completion(messages)
    pattern = r"<correctness>(.*?)</correctness>"
    match = re.search(pattern, completion, re.DOTALL)
    if match:
        return match.group(1).strip()
    else:
        raise ValueError("Did not find <correctness></correctness> tags.")
```

Here `build_grader_prompt` wraps the answer and rubric in a user message, `get_completion` calls `client.messages.create` and returns the reply text, and `golden_answer` holds the criteria for a correct answer. When the tags are missing, the function raises a `ValueError` and returns no grade.